For work that happens inside webpages, Claude Haiku 5.5 supports a tool that Claude Haiku 4.5 lacks. A developer whose application still calls Claude Haiku 4.5 cannot use it with that model, while one who has switched to `claude-haiku-5-5` can. The feature is the browser use tool, and its identifier is `browser_toolset_20260801`.